`request_id` is the identifier that the Prior Authorization Review Skill in Anthropic's anthropics/healthcare repository generates for a prior authorization request. It is created in Step 1 of the Intake & Assessment subskill, where request details are collected. The value consists of the member's insurance ID, an underscore and a timestamp:

```
request_id = f"{member_id}_{timestamp}"
```